Zoom's four supported OAuth flows differ in what they ask of a person, according to the authentication-flows guide in the partner-built Zoom plugin for Claude. Server-to-Server OAuth needs no user interaction at all. Authorization Code and Authorization Code + PKCE both rely on a user consent flow. Device Code works differently from both, because the user enters a code on a separate device.